**Q: I'm new to this and a bit lost on the order of things. Once my Zoom media bot is deployed, what actually happens from start to finish during a meeting?**

The Zoom plugin for Claude (partner-built, in anthropics/knowledge-work-plugins) lays out four runtime steps for its REST API + RTMS pattern, where RTMS is Zoom's WebSocket channel for real-time media:

1. Call `GET /meetings/{meetingId}` to get the meeting details.
2. Wait for the `meeting.rtms_started` webhook.
3. Connect to the RTMS WebSocket and subscribe to media such as audio, video, transcript and chat.
4. Receive real-time audio chunks, video frames and transcripts, along with events such as a participant joining or leaving and speaking status.

The first step uses the plugin's `zoom-rest-api` skill, and the WebSocket connection uses its `rtms` skill. Your bot connects only after the webhook arrives.